**Q: I went looking for where the Anthropic API key goes in a curl call that creates a Managed Agents session on Amazon Bedrock. Which header is it?**

The curl example for Create Session on Amazon Bedrock (beta) uses no Anthropic API key. It authenticates with AWS credentials through SigV4, AWS's request signing scheme. Three pieces do the work: `--aws-sigv4` names the Region and the `bedrock` service, `--user` passes the access key ID and secret access key, and a header carries the session token.

```bash
curl https://bedrock.$AWS_REGION.amazonaws.com/anthropic/v1/sessions \
    -H 'Content-Type: application/json' \
    -H 'anthropic-version: 2026-10-21' \
    -H 'anthropic-beta: managed-agents-2026-04-01' \
    --aws-sigv4 "aws:amz:$AWS_REGION:bedrock" \
    --user "$AWS_ACCESS_KEY_ID:$AWS_SECRET_ACCESS_KEY" \
    -H "x-amz-security-token: $AWS_SESSION_TOKEN" \
    -d @body.json
```

Here `body.json` holds the session's JSON request body.